**How to Give a Running Managed Agents Session New System Context (Python)**

Suppose your application learns the user's timezone after a Claude Managed Agents session has already started. You cannot place this fact in the agent definition's `system` field, because that field sets the top-level system prompt and stays fixed for the lifetime of the session. The tool for the job is a `system.message` event, which adds a `role: "system"` turn to the session's system context and leaves the original prompt in force.

First, confirm that the agent's primary model supports the event. The supported models are Claude Fable 5.2, Claude Mythos 5.2, Claude Fable 5.1, Claude Mythos 5.1, Claude Fable 5, Claude Mythos 5, Claude Opus 4.8 and later, Claude Sonnet 5.5 and later, and Claude Haiku 5.5. Claude Sonnet 5 is not among them.

Next, send the event through the beta namespace of the Python SDK:

```python
client.beta.sessions.events.send(
    session.id,
    events=[
        {
            "type": "system.message",
            "content": [
                {"type": "text", "text": "The user's current timezone is America/New_York."},
            ],
        },
    ],
)
```

The `content` list holds text items shaped like `{"type": "text", "text": "..."}`. It takes at least 1 and at most 1000 of them, so several facts can travel in one event as separate items.

You do not need to repeat the event on later turns. The appended text governs the turn it accompanies and every turn that comes after it.